Some parts of a Claude API error response are optional, and Python code should allow for that. `error.details` and the nested `error.details.error_code` appear only in some responses. The latest Python SDK surfaces them as `e.details` and `e.error_code`. The remaining fields map as follows: the HTTP status becomes `e.status_code`, `request_id` becomes `e.request_id`, `error.type` becomes `e.type` and `error.message` becomes `e.api_message`. In all of these, `e` is the caught `anthropic.APIStatusError`.